**I've scrolled through every event of my stuck self-hosted Managed Agents session and found no error. Shouldn't a worker failure show up there?**

The typical one won't. When a self-hosted worker fails the work item it claimed, the usual cause is a memory-store mount error, and that error is logged only on the worker host. The client-side symptom is a `session.status_idle` with `requires_action` and no pending tool call to answer.

Read the worker host's logs, fix the problem there, and then re-queue the work with an interrupt. In TypeScript:

```ts
await client.beta.sessions.events.send(session.id, {
  events: [{ type: 'user.interrupt' }],
})
```

Keep that order: the host gets fixed first, and `user.interrupt` follows.